**Setting the advisor tool's `model` when the executor becomes Claude Fable 5.2**

The `model` in the advisor tool definition (beta) selects the advising model. Once the executor, the model that consults it, changes to Claude Fable 5.2, this value has to be `claude-fable-5-2` or `claude-mythos-5-2`:

```json
"model": "claude-fable-5-2"
```

That definition lives in `tools`, so start using the new value in new conversations. If a request resends earlier thinking blocks after the value changed, it fails the prefix check, which detects mid-conversation edits. The result is a 400 error, except when `prefix_mismatch_behavior` is `"drop_block"`.